# Questions and answers: deploying a Zoom Meeting SDK Linux bot on a server

The answers here reflect the `meeting-sdk/linux` skill in the Zoom plugin, a partner-built plugin in Anthropic's knowledge-work-plugins GitHub repository. The Zoom Meeting SDK for Linux runs bots without a GUI, often in Docker.

**Is there an official project that already uses Docker Compose?**
Zoom's Headless Sample, at zoom/meetingsdk-headless-linux-sample on GitHub, does. It is configured through TOML, offers a CLI, and demonstrates integration with AssemblyAI, Anthropic AI and production-ready config management.

**Why would a bot with no interface fail to build over XCB?**
The skill traces XCB build errors to missing X11 libraries. Installing the libxcb packages fixes them. Its Ubuntu dependency list includes, among others:

```bash
apt-get install -y libx11-xcb1 libxcb-xfixes0 libxcb-shape0 libxcb-shm0 \
    libxcb-randr0 libxcb-image0 libxcb-keysyms1 libxcb-xtest0
```

**What explains a crash during authentication?**
A segfault at auth points to an OpenSSL version mismatch. The remedy the skill gives is to install libssl1.1.

**The bot runs in a container but captures no sound. What is missing?**
The PulseAudio config is missing. Creating `~/.config/zoomus.conf` is the fix, and the file holds these two lines:

```
[General]
system.audio.type=default
```

The skill calls PulseAudio the number one issue for raw audio in Docker, because raw audio depends on PulseAudio and this file even in a headless environment.